A consolidated Agent Skill is a broader set of instructions for Claude that takes over from several narrow Skills. Its own evaluation results determine whether the merge goes ahead: they must confirm performance equivalent to the individual Skills being replaced. For instance, `sales-operations` should stand in for `formatting-sales-reports`, `querying-pipeline-data`, and `updating-crm-records` only when its evaluations confirm that equivalence.